**How to check on a Message Batch and find its results with curl (Claude API)**

These steps use the Claude API's Retrieve a Message Batch endpoint at `api.anthropic.com`, which belongs to the Message Batches API. You need an API key in the environment variable `ANTHROPIC_API_KEY` and the ID of an existing batch.

**1. Store the batch ID.** The ID is a string, and it fills the `message_batch_id` path parameter, the only path parameter that the endpoint has.

```bash
export MESSAGE_BATCH_ID=msgbatch_013Zva2CMHLNnXjNJJKqJ2EF
```

**2. Retrieve the batch.** Send the key as a Bearer token in the `Authorization` header.

```bash
curl https://api.anthropic.com/v1/messages/batches/$MESSAGE_BATCH_ID \
    -H 'anthropic-version: 2026-10-21' \
    -H "Authorization: Bearer $ANTHROPIC_API_KEY"
```

**3. Repeat the command while you wait.** Retrieval is idempotent, and you can use it to poll until the Message Batch is complete. Each response includes a `processing_status` field, with a value such as `"in_progress"`.

**4. Request the results separately.** The retrieve call describes the batch, and the results are at another address. Find the `results_url` field in the response and make a request to the URL that it holds. For the batch above, Anthropic's example response gives this value:

```json
"results_url": "https://api.anthropic.com/v1/messages/batches/msgbatch_013Zva2CMHLNnXjNJJKqJ2EF/results"
```

In that example the URL is the batch's own address with `/results` added at the end.